# Decision Guide: Accept the Enterprise Frontier Safeguards Terms or Finish Without Them

A company on Claude Platform that Anthropic has approved for Enterprise Frontier Safeguards (EFS, in beta) reaches a choice in the Verification Portal, Anthropic's program application site: accept the terms or leave them for now. One application covers up to three things, and the choice depends on which of them the company wants.

| What you want | Accept the terms? | What comes next |
| --- | --- | --- |
| EFS | Yes | Add cloud resources |
| Only Enterprise Data Controls | Yes | No storage bucket of your own is needed |
| Only the data retention exemption | No | Finish without the terms |

**EFS or Enterprise Data Controls.** These share one set of terms, so there is no separate agreement to pick for each. Confirm the program requirements, then accept.

**The exemption alone.** Covered Models are the models that require data retention. The exemption lets an organization that already has Legacy zero data retention (Legacy ZDR) use supported Covered Models under Legacy ZDR. It applies only to organizations for internal use without HIPAA readiness turned on. Eligible organizations marked **Internal use** receive it either way, with the terms accepted or without them.

To take this route, click **Finish without terms** when the portal shows the EFS terms. If that button is absent, click **Cancel**. Both preserve the use that you marked, and neither creates a new organization.

**Undecided about EFS.** Finishing without the terms leaves the option open, because you can accept them later. Acceptance is something that you can't undo yourself.